**`--resume`, `.husky` and DNS cache commands in Claude Code 2.1.90**

The `--resume` picker in Claude Code stopped showing sessions created by `claude -p` or by SDK invocations in version 2.1.90. `.husky` joined the protected directories for acceptEdits mode in the same release. `Get-DnsClientCache` and `ipconfig /displaydns` were removed from auto-allow as well, with DNS cache privacy given as the reason.